Installation finished cleanly, yet a documentation-site builder can't get its changelog agent going. Saving the agent with its issue-tracker connection fails, starting a session with the code repository fails, and storing a token for the sandbox's environment fails too.

All three features are off after a self-hosted Claude Managed Agents server is installed. Five features need a server setting first: MCP servers, Git repositories, web tools, environment variable credentials and the Files API. The failures map to three of them. Until each is set up, you can't:

- save an agent that names an MCP server
- create a session with a `github_repository` resource
- create an `environment_variable` credential

The order of work matters. The team lists which of the five features the application uses, sets those up on the server, and only then creates the application's agents.